An operations analyst at a retail chain has an agent that reviews new store proposals. It examines costs, then staffing, then suppliers, one after another, and everything piles into one long conversation. She asks her developer whether splitting the work would gain anything.

Subagents in the Claude Agent SDK address each complaint. A subagent is a separate agent to which the main agent delegates through the Agent tool, and it brings three benefits. The first is specialization: each subagent is an expert in its domain. The second is separate context: each has its own conversation history and tools, so the supplier research stays apart from the cost analysis. The third is parallelization: multiple subagents can work simultaneously on different aspects of the proposal.

The developer adds `"Agent"` to `allowed_tools` in the Python `ClaudeAgentOptions`, writes delegation instructions and creates one markdown file per subagent in `.claude/agents/`.